Tomasz is writing both ends of an internal Model Context Protocol (MCP) setup and wants slow tool calls to come back as pollable handles. His question is how the two sides tell each other that they support this.

That behavior is the MCP Tasks extension, and it is negotiated through capabilities using the identifier `io.modelcontextprotocol/tasks`. The client includes the identifier in its per-request capabilities:

```jsonc
{
  "jsonrpc": "2.0",
  "id": 1,
  "method": "tools/call",
  "params": {
    // Other fields...
    "_meta": {
      // Other fields...
      "io.modelcontextprotocol/clientCapabilities": {
        "extensions": {
          "io.modelcontextprotocol/tasks": {},
        },
      },
    },
  },
}
```

On the other side, the server advertises the same extension in its own `server/discover` capabilities. With both declarations in place, Tomasz's server can decide for each supported request whether to return a task or the normal result.